**I assumed a test case in a Claude app eval is always a prompt string. But our requests include a PDF and a user profile. Do I drop those?**

Keep them. An eval input is often just a prompt string, but each case must carry everything the app's entry point actually consumes. Depending on the flow, that can include attached files or images such as your PDF, user metadata or a profile, summarized memory of prior conversations, a conversation prefix, or a path to a docker image or workspace for an agent to run in. Don't force a schema onto the cases. Ask what one request into the flow carries besides the text, and let that define the input: for you, prompt plus PDF plus profile.